A person curious about local help for homeless people could ask Claude, "What community organizations serve homeless populations in Denver?" Someone led by a personal interest might instead write, "Find nonprofits working on ocean conservation in the Pacific Northwest". The first prompt is local charity research and the second is interest-based discovery. On paid Claude plans, both are uses for the Benevity connector, which searches Benevity's database of verified nonprofits.